**One question decides where a file's text goes**

Would the user expect Claude to trust this file? When the user expects Claude to follow it, its text can be part of a user message. When it's an instruction file under the operator's sole control, it can travel in a system message on a Claude model that accepts those, loaded once, with later versions appended. When the answer is no, whether for a file or for stored memory, even the initial copy has a single permitted location in a Claude API request: a `tool_result` block, which carries tool output.